**Q: I'm new to Zoom development and want my own branded meeting interface on the web. Where does the Zoom plugin's preflight checklist say to begin?**

Step one of the Meeting SDK Web Client View 5-Minute Preflight Runbook, in the Zoom plugin from Anthropic's knowledge-work-plugins repository, is to confirm the integration surface. In other words, check that your project really is a Meeting SDK embed path for Web Client View, and not one that uses only a REST `join_url`.

As for the branded interface, the runbook advises holding off. Choose the default, full UI first, and move to a custom UI only once joining and starting meetings works stably.